A Claude Cowork user might ask to "analyze my sales calls for brand voice", "extract brand voice", "create a style guide", "create guidelines from calls" or "generate brand guidelines". Another might upload meeting recordings, transcripts or brand documents for brand analysis, or want an existing discovery report turned into actionable guidelines. All of these requests are intended to invoke one skill in Tribe AI's Brand Voice plugin, the one called guideline-generation.